Writing, searching and automating data entry are the jobs that Claude-powered AI features handle for millions of users, ranging from single individuals up to Fortune 100 companies, in one collaborative AI workspace built for teams and agents to work side by side. That workspace is Notion, profiled in Anthropic's case study on Claude Managed Agents under the software industry, with a large company size and a North America location.